**Cleanup question: should I strip stale `[elapsed …]` markers from history so only the current one remains?**

*Keeping old times around feels sloppy. I was also considering moving the clock to the system prompt.*

Leave them where they are. In the elapsed-time clock pattern that Anthropic measured with Claude Opus 5.5 on the Claude API, each request adds a marker such as `[elapsed 252s]` to the newest `user` message, and all earlier markers stay in place. That is what keeps the cached prompt prefix matching on the next request. The system prompt is not touched at all, so the clock doesn't belong there. If you run a team, meaning a lead agent plus helper agents, don't give each agent its own timer: every agent in the team reads the same clock.